**A notebook for finding, proving and fixing on the crew's demo pull request**

The pr-review-crew quickstart includes a demo pull request whose change has a bug that none of its own tests catch. Readers who want to see the find, prove and fix steps on that pull request in notebook form can turn to one of the two notebooks the quickstart's README lists. It uses the Claude Agent SDK and lives in claude-cookbooks under `claude_agent_sdk/pr_review_crew/pr_review_crew.ipynb`. Its title is "Unblocking Code Review with the Claude Agent SDK".